**Q: Does Anthropic have anything written up on rolling out Cowork company-wide? I mean something hands-on.**

Yes. Anthropic's guide "Deploying Claude across your organization: How Anthropic uses Cowork" is meant for that purpose. Anthropic describes it as a practical guide for deploying Claude Cowork across a business. It contains use cases, timelines, and lessons drawn from Anthropic itself and from other organizations. The guide appears among the resources on claude.com and is listed as a 35-minute read. As the subtitle indicates, part of the material is Anthropic's account of how it uses Claude Cowork internally.